Which clue should win when a bill could plausibly land in two accounts? An electrician asks this about a supplier invoice whose description is vague. The ap-processor skill in Anthropic's small-business plugin answers with a fixed ranking in its coding rules:

1. The vendor's history in this ledger.
2. The purchase order (PO), which carries the job code when it was written against a job.
3. The line detail on the bill.
4. The owner's stated rule, which holds until the owner changes it.
5. If nothing above applies, ask.

Claude is told to use the strongest available signal and stop, because "Stacking weak signals produces confident nonsense." If the electrician's earlier bills from this supplier all went to one account, that history settles it and the weaker clues are not piled on top.